During Anthropic's Agent SDK workshop, Chen tells his agent that he prefers short bullet summaries. Follow-up questions respect that, although he hasn't switched on anything related to remembering. He closes the terminal, runs the agent the next morning, and the preference is gone.

Two kinds of memory are involved in the Agent SDK for Python. Within-session memory, where a follow-up question keeps its context, works at every stage of the workshop with no toggle, because `ClaudeSDKClient` preserves conversation history while it is connected. Cross-session memory, where the agent still knows a preference after the terminal is closed and the program is run again, needs a persistence layer. Stage 3 of the workshop adds that layer, and its `ENABLE_MEMORY` setting is what unlocks it. To have the bullet preference survive overnight, Chen needs `ENABLE_MEMORY`.